**Optional headers when archiving an agent on Bedrock**

A request that archives a Claude Managed Agents agent on Amazon Bedrock may carry a version string and a list of beta values in its headers, and neither is marked as required. The string goes in `anthropic-version`. The list, an array whose items are of type `AnthropicBeta`, goes in `anthropic-beta`. These two optional headers belong to the beta Archive Agent endpoint at `POST /anthropic/v1/agents/{agent_id}/archive`.